**How does Idiolect check that its output really matches my style?**

It scores the output. Idiolect, a Claude marketplace plugin for writing in a user's own voice, rates each draft or rewrite that it returns on LUAR, a voice-fidelity metric, which is a measure of how closely a text matches the person's voice. The listing describes LUAR as validated and says that with it "the match is measured, not guessed." The word "validated" is the listing's own characterization. Scoring text is one of the things Idiolect lets you do for free, and the plugin's tools include one named `score_voice`.